**Filling in checkboxes, selects and text fields with the Claude API browser toolset**

When a checkbox on a page must be set, the Claude API's beta browser toolset expects a boolean. For a select element, it expects either an option value or text. The same action also handles inputs and textareas, so it serves all four form element types. The beta Messages reference names that action `form_input` and its input object `BetaBrowserFormInputInput`.

```json
{
  "target": { "type": "ref", "ref": "ref_7" },
  "value": false
}
```